Marta runs purchasing for a small bakery chain. Before leaving the shop she asked Claude Cowork to visit several flour suppliers' websites and collect their prices, then she quit the Claude Desktop app on the back-office computer. She assumed a task running on Anthropic's servers could finish the web clicking without it.

The missing piece is the desktop app. Browser use in Claude Cowork, where Claude drives a browser as part of a task, reaches things on her computer. It therefore needs the Claude Desktop app open on that machine, even when the session runs in the cloud. Marta should leave the app open on the office computer whenever a task involves navigating websites. Cowork is available on paid plans (Pro, Max, Ultra, Team and Enterprise), and Claude Desktop runs on macOS, Windows and Linux (beta).